A contractor hired to finish a climbing gym's class-scheduling assistant has to email the account owner and say what access the job requires. The assistant already gets tokens from Idira, and Claude Platform must now be told to accept them.

The feature is Workload Identity Federation (WIF), which exchanges a JWT-SVID (the short-lived identity token from Idira Secure Workload Access, or SWA) for an Anthropic access token. It relies on three Claude Platform resources:

1. A federation issuer, which registers the SWA trust domain's issuer URL.
2. A federation rule, which matches the workload's SPIFFE ID and the token audience.
3. A service account, which the workload acts as when it calls the Claude API.

The contractor's email should therefore ask for permission to create service accounts, federation issuers and federation rules in the Claude Console. All three permissions are prerequisites of the setup.